**When is updating a Claude Tag domain entry the right operation, and does "update" cover every kind of edit equally?**

Reach for an update when the entry should match a different set of requests. A typical case is an allow entry for a status host that permits `GET`, `HEAD`, and `OPTIONS` and now has to permit `POST` too. That request can be small, because the fields you leave out keep their values.

Changing what the entry does is a bigger request. Converting allow to block, or block to allow, requires more fields than a change to the match does, so a minimal partial update isn't a template for it. Domain entries belong to a Claude Tag Bundle and are edited with the beta Claude Tag API, available only to Claude Enterprise organizations.